Sustained throughput and reliability at the level enterprise customers expect were the benefits one customer credited to running Claude models on Azure. The same customer said that pairing frontier model quality with enterprise-grade infrastructure is what makes its product viable for the Fortune 500. Those claims came from Bolt, in Anthropic's announcement that Claude in Microsoft Foundry had become generally available.